The Claude Console is where the user creates an MCP tunnel for the manual-credentials quickstart driven by `/create-docker-mcp-tunnel` (mcp-tunnels plugin). From the sidebar, the path is Manage → MCP tunnels → New tunnel, where the tunnel gets a name. "Set up programmatic access" stays off, because this quickstart uses manual credentials. After opening the tunnel, the user copies two values from its Connection section: the Domain, which looks like `abcd1234.tunnel.anthropic.com`, and the Token, which appears after clicking the eye icon.